The Office Telemetry Dashboard is no longer supported by Microsoft, but Microsoft keeps the Office Telemetry Log. The two are separate, so the end of dashboard support does not take the log away. An admin investigating add-in problems with Claude for M365 on Windows can still consult the log for add-in CPU and runtime error events, provided the `EnableLogging` policy has been turned on.